Nothing caps spending on a usage-based Claude Enterprise plan until an administrator puts a cap in place. That cap can apply to a single member, to a group of members, or to the organization as a whole. These controls are called spend limits, and setting them is part of the admin steps for enabling Claude Code under usage-based pricing.